The start config is the `config` argument of `startMeeting` in the Zoom Meeting SDK React Native wrapper. Its required fields are `userName` and `zoomAccessToken`. The Wrapper API Reference in the partner-built Zoom plugin for Claude, which lists highlights of this config, names `meetingNumber`, `vanityID` and `inviteContactId` as optional fields. The signature of the receiving method is:

```ts
startMeeting(config): Promise<number>
```